The Anthropic account team and the Microsoft seller are the two contacts for data handling matters on Claude in Microsoft Foundry, and their roles overlap only in part. Either one takes questions about an Azure subscription's retention settings, and either one takes requests for legacy zero data retention (Legacy ZDR). The Anthropic account team is the contact for requesting the HIPAA configuration and for asking whether you qualify to use Covered Models, which otherwise require 30-day retention, with zero data retention.